**Two safety topics in a generated protocol: pregnancy and unanticipated problems**

Anthropic's clinical-trial-protocol skill, published in the anthropics/life-sciences repository, treats pregnancy in protocol Section 8.3.9 and unanticipated problems in Section 8.4. Both are written during its Step 4 subskill.

Pregnancy reporting continues past the first notification. Follow-up runs through delivery until the outcome is known, whether that is a live birth, a miscarriage, an elective termination, an ectopic pregnancy or a stillbirth. A report then records the outcome along with complications and any birth defects. Details of the infant's health at birth are sought only if the participant consents. The rules extend to men in the trial, who must report a partner's pregnancy that occurs during the study; the sponsor is told within 24 hours and the pregnancy is followed to outcome. Should the intervention have a pregnancy registry, participants get information about it and encouragement to join, though participation is voluntary.

An unanticipated problem is defined by a test that the skill attributes to OHRP/FDA, and every part must be met. The incident, experience or outcome must be unexpected, meaning that the protocol, consent form, investigator brochure or device labeling does not describe its nature, severity or frequency. It must be related or possibly related to taking part in the research. Finally, it must suggest that participants or others face greater risk of harm than previously known or recognized.

Some of the skill's examples are clinical: a cluster of similar adverse events pointing to increased risk, or a single serious injury nobody anticipated. Others concern how the study is run: a risk-increasing protocol deviation, a confidentiality breach, lost study drug or device, a participant complaint about research conduct that raises safety concerns, and a consent error affecting participant rights or welfare.